**Glossary: file exchange terms in Claude Managed Agents (beta)**

The terms below describe how files enter and leave a Managed Agents session that runs in a cloud environment. Together they form a two-way bridge built on the Files API: reference data travels from the host application to the agent, and the agent's artifacts travel back.

**File resource.** An entry of `type: "file"` in a session's `resources` array that refers to an already uploaded file by `file_id`. It is the host-to-agent half of the bridge.

**`mount_path`.** An optional field on a file resource that should be an absolute path when set. It is rooted under `/mnt/session/uploads/`, so `/data.csv` places the file at `/mnt/session/uploads/data.csv`. Missing parent directories are created automatically. With no `mount_path`, the location is `/mnt/session/uploads/<file_id>`.

**Session outputs.** Files that the agent writes to `/mnt/session/outputs/`, which make up the agent-to-host half. The Files API captures them automatically, and the host can list and download them afterwards. A self-hosted sandbox, where tools execute in a container that the developer controls, has no such directory.

**`scope_id`.** The filter on the Files API list call that limits results to a single session, written `?scope_id=<session_id>` in REST. It takes the ID returned by `sessions.create()` exactly as given, for example `sesn_011CZx...`, because the API validates the prefix. The filter requires the `managed-agents-2026-04-01` beta header.

**`downloadable`.** A field on each listed file. A session-scoped list holds the mounted input files as well as the agent's outputs, so TypeScript code skips the inputs with `if (!f.downloadable) continue;` before it calls `client.beta.files.download(f.id)`.